# Troubleshooting: low cache reads in a long Claude API agent session

**Symptom.** Prompt caching is on, but the `usage` fields show few tokens read from the cache, or none. A cache read reuses a stored prompt prefix, and a cache write stores one.

**Case 1: nothing is ever read.** Look for text at the top of the system prompt that changes on every request, such as a status line. Anthropic ran a 20-issue triage job on Claude Sonnet 5 with the 5-minute cache and a 25-token status line at the front of the system prompt. The job got no cache reads and averaged $4.24 USD per run, which is above its cost with caching switched off.

*Fix:* move the line to the end of the newest user turn, past the last cache breakpoint (the marker that ends a cached prefix). With the same 25 tokens placed there, the run averaged $0.59 USD.

**Case 2: reads are healthy, with sudden large writes.** Check whether the agent changed effort or gained a tool partway through. In a longer version of the triage agent, also on Claude Sonnet 5 with the 5-minute cache, moving from low to default effort caused 39,000 cached tokens to be written again, and adding one tool caused 60,000. Those sessions paid $0.23 USD each in re-writes, and cache reads dropped to 85% of prompt tokens from the 91% seen with no changes.

*Fix:* make both changes together on the first request after compaction, the step that summarizes the conversation when the prompt passes a token trigger. That timing kept reads at 91%.

**Case 3: the fix was applied one request early.** Changing settings on the request that triggers compaction gave 86% reads. Its summarization pass wrote the 81,000-token context instead of reading it, costing $0.21 USD against $0.04 USD.